**Q: Which roles can the `mcp.ToMessage` helper in Claude's Go SDK convert, and what comes back for anything else?**

That depends on the major version. In v2, the version for API version `2026-10-21`, `mcp.ToMessage` accepts `user` and `assistant`. Any other role makes it return an `*mcp.UnsupportedValueError`.

Version 1 made no such check and copied whatever role it received into the resulting message. Input that passed through the helper on v1 can therefore produce an error after you upgrade. If the values you convert may carry a role other than those two, handle `*mcp.UnsupportedValueError` at the call site or filter those values out beforehand.